**Save plugin** is the control that adds a plugin made with **Create with Claude** to your account in claude.ai or the Claude desktop app. Before it appears, Claude writes the skills and commands, includes the connectors you chose, and assembles everything as a `.plugin` file. The file is shown as a file card in the conversation, and **Save plugin** is on that card. Once saved, the plugin is listed on the your plugins page.